A developer who has never used Anthropic's hosted agent service can still begin by running Claude Managed Agents on their own infrastructure, since prior use isn't required. What they need is access. Members of an organization that already has it get there by signing in to the Claude Console and switching to that organization. Everyone else asks their Anthropic account team for access to self-hosted Claude Managed Agents.